A minimal `POST /v1/agents` body in Claude Managed Agents (beta `managed-agents-2026-04-01`) has a `name`, a `model` and a `tools` array, and the response carries an ID like `agent_abc123`. The example uses `claude-opus-5-6` and the `agent_toolset_20260401` toolset with both web tools off. It sets the `auto` permission policy, under which a tool call can pause for approval.

```json
{
  "name": "Coding Assistant",
  "model": "claude-opus-5-6",
  "tools": [
    {
      "type": "agent_toolset_20260401",
      "default_config": { "permission_policy": { "type": "auto" } },
      "configs": [
        { "name": "web_fetch", "enabled": false },
        { "name": "web_search", "enabled": false }
      ]
    }
  ]
}
```